`AnthropicClient` in the Anthropic C# SDK v13 (Claude API version `2026-10-21`) authenticates with one of `ApiKey`, `AuthToken` or `ClientOptions.Credentials`. Setting a second one throws an `ArgumentException`. A property set to `null` is not counted, so on `ClientOptions` that you built yourself, clear the old credential to `null` before you assign the replacement.

```csharp
// Throws an ArgumentException in v13
AnthropicClient client = new() { ApiKey = apiKey, AuthToken = token };
```